# The boundary of the guarantee in Claude structured outputs

Structured outputs on the Claude API consist of two features. JSON outputs, set with `output_config.format`, shape Claude's response, and strict tool use (`strict: true`) validates tool names and inputs. With JSON outputs, the developer sends a schema and Claude returns matching JSON in a text content block. Four limits mark where the work returns to the application.

**The schema language is bounded.** Schemas use standard JSON Schema, within a set of JSON Schema limitations and complexity limits. A schema that is valid in another tool therefore still needs to be checked against those limits.

**Objects need named keys.** Claude fills the keys that a schema lists. A map, dictionary, or record type names none, which leaves Claude with nothing to fill. An object describing a book's publisher should list `name` and `city` as keys instead of being typed as a dictionary of strings.

**Some declared rules are not enforced.** The API does not enforce string lengths or some nonstandard keywords. If a catalog's title column holds 80 characters, the code that receives the JSON has to measure the title itself. Strict tool inputs have the same gap, so a tool handler needs those checks too.

**A response can end early.** A refusal can stop the output, and so can the token limit. For this reason the stop reason, which the API reports to explain why Claude stopped, is read before any parsing begins. In rare cases a response might not match the schema, and on models later than Claude 5.5 a stop reason can indicate when that happened.

The first two limits are handled while writing the schema. The last two are handled on every response: first the stop reason, then the parse, then the length and keyword checks.